**How to pick scopes for managing a Zoom Team Chat shared space**

These steps follow the granular OAuth scopes reference in the Zoom plugin for Claude, part of Anthropic's knowledge-work-plugins repository. That reference lists the scope strings for each Zoom API endpoint. Its Shared Spaces category under Team Chat has thirteen endpoints, and twelve of them are listed in two forms: the plain scope shown below and the same string with `:admin` appended.

1. **Set up the space.** Use `team_chat:write:shared_space` to create it and `team_chat:update:shared_space` to update its settings.
2. **Look it up.** One space is fetched with `team_chat:read:shared_space`, and spaces are listed with `team_chat:read:list_shared_spaces`.
3. **Manage members.** Add them with `team_chat:write:shared_space_members`, list them with `team_chat:read:list_shared_space_members`, and remove them with `team_chat:delete:shared_space_members`.
4. **Change roles.** Promoting members to administrators is a write operation, `team_chat:write:shared_space_administrators`. Demoting administrators to members is a delete operation, `team_chat:delete:shared_space_administrators`.
5. **Work with channels.** List the space's channels with `team_chat:read:list_shared_space_channels`. For the "Move shared space channels" endpoint, use `team_chat:update:shared_space_channels`.
6. **Hand over or remove the space.** Ownership is transferred with `team_chat:update:shared_space_owner`, and the space is deleted with `team_chat:delete:shared_space`.

Step 5 contains the one exception. "Move shared space channels" is the only Shared Spaces endpoint with no `:admin` variant in the reference, so a scope list built by appending `:admin` to every string above would contain one entry that the reference does not show.